**Q: Before I start on the Modal sandbox example in claude-quickstarts, what should I have installed and logged into?**

The Modal demo in anthropics/claude-quickstarts, which runs managed-agent sessions in Modal Sandboxes, needs Python 3.12. For Modal, install the package and run its setup:

```sh
pip install modal
modal setup
```

You also need the `ant` CLI at version 2.0 or later, and `jq`, which the instructions use to read resource IDs out of `claude-lock.json`. For Anthropic credentials there are two options: run `ant auth login` once, or export `ANTHROPIC_API_KEY` in your shell. Either one is enough.